**I heard a Social Studies lookup in the Learning Commons Knowledge Graph has to name a state. True?**

True. According to the `k12-lesson-plan-creation` skill in Anthropic's k12-teacher-skills repository, Social Studies standards in the graph live only under the U.S. state and never under `Multi-State`. For that reason the skill requires `jurisdiction="<state>"` alongside `academicSubject="Social Studies"` when calling `find_standard_statement`:

```
find_standard_statement(code=<code>, academicSubject="Social Studies", jurisdiction="<state>")
```

The skill's general rule for all subjects is to pass `academicSubject` and `jurisdiction` when they are known. Social Studies is stricter, because the jurisdiction is marked as required.